The `search` skill in Anthropic's enterprise-search plugin has Claude rank results from connected tools on four factors. Relevance asks how well a result matches the query intent. Freshness puts more recent results higher for status and decision queries. Authority weighs the kind of material a result comes from, such as official docs or chat messages. Completeness ranks results with more context higher.